After a long back-and-forth with a restaurant buyer, a coffee wholesaler wants the exchange recorded in HubSpot so he can recall it at a glance before his next call. Should the whole conversation go in?

The `crm-autopilot` skill in Anthropic's small-business plugin tells Claude not to paste a full email thread into the activity body, the text of the logged entry. Its gotchas reference describes HubSpot activities as meant for fast scanning, not as a transcript archive: a 12-message thread there is useless, while a three-sentence summary of what was agreed is actionable. The summary names the decisions, the numbers and the next step, as in the skill's example:

> **Activity body:** Sarah confirmed scope for Q2 expansion — 50 seats, USD 18K ACV, start date June 1. She'll send the signed SOW by Friday. No open questions.